`enforced_spend_limit_reached`, `ramp_limit_exceeded` and `schema_compilation_rate_limit_exceeded` are error codes of the Claude API's beta Create a Message endpoint, `POST /v1/messages`. All three arrive with HTTP status 429. A client reads the code from `error.details.error_code` in the response body. On a streaming call, the 429 status applies when the API rejects the request before the stream starts. After that point the status is already 200, and a later error travels through the stream without a status of its own.